# Pinning and blocked scans: what a pin costs and what it protects

In the Claude Platform Plugins API, the served version of a plugin is the version members get. Pinning means that a different version is served only when someone chooses it. Much of the handling of a blocking content scan turns on whether the plugin is pinned.

**The cost.** Suppose a scan withholds an organization-owned plugin in a `manual` marketplace. Pointing `served_version_id` at an earlier version whose scan does not withhold the plugin returns it to members, and it also pins the plugin permanently. The repaired version then needs a second change of `served_version_id`, made after its scan reads `pass` or `warn`.

**The exposure without a pin.** During release pipeline setup, a plugin that is not pinned yet can be lost to members after an upload. The options for moving past a blocked version are tried in a fixed order. First comes another stored version that already has the wanted content. Second, when the plugin is unpinned and the scan does not withhold its served version, finish the setup with that served version and send the new one through the steps for each new build. Uploading a new version during setup is for every remaining case.

**The protection.** At a new build the plugin is pinned, so a blocked build leaves members on the served version. The pipeline can wait: it keeps the new version's ID, and a later run skips the upload and begins at **Check the new version's scan** with that ID. Any upload counts as the next build, later builds can still go out, and the blocked build needs no more checks after a later one is promoted.